# How to trace where a service credential goes with the self-hosted Agent Proxy

Claude Code sessions behind a self-hosted Agent Proxy get your services' credentials added to their requests by the proxy. Use these steps to work out whether Anthropic holds or can receive a given credential.

1. **Find where it's stored.** Credentials saved in your organization's settings are stored by Anthropic. They can come down to the proxy as secrets and tokens in Anthropic's answer to a check, the request description that the proxy sends before forwarding. Secrets you keep on the proxy's machine are held by the proxy.

2. **For a secrets file entry, read `allowed_hosts`.** When the list includes no Anthropic host, the proxy doesn't send the secret to Anthropic. A Google Cloud ID token that the proxy creates follows the same rule.

3. **For the proxy's cloud identity, look at the calls that use it.** The proxy doesn't send that identity's credentials to Anthropic, but such a call can return a credential in a response to the session.

4. **Check what services send back.** A service that repeats a credential in a response exposes it to the session. What a session reads can reach Anthropic, for example in its transcript, which is the exception to steps 2 and 3.

5. **Account for the proxy machine's other contents.** The proxy has the Agent Proxy key, which identifies it to Anthropic, and the key of its interception certificate authority (CA), which lets it decrypt sessions' requests. Only that CA's certificate is given to sessions. The secret a runner starts with is also visible to the proxy.